**The `command` plugin source in Claude Code**

A `command` plugin source in `marketplace.json` gets a plugin's directory from a shell command on the user's machine. It fits cases where an installed tool produces the plugin, such as an IDE that renders its plugin for the toolchain the user has selected. Claude Code runs the command when the user installs or updates the plugin, and again once per session. Users therefore receive the tool's changed output without reinstalling.